Which version of an agent does a deployment managed by the Anthropic Terraform provider run? If the configuration states a number, that version is deployed. With no number, the latest version is pinned at creation, and pinned again if the agent's `id` changes. Deleting a number that was previously set leaves the deployment on the version it currently has. The attribute behind these rules is `version`, in the inner `agent` object of `anthropic_beta_deployment`.

```terraform
# version omitted: latest is pinned at creation or when id changes
agent = { agent = { id = "agent_011CZkYpogX7uDKUyvBTophP" } }
```